The buyer-follow-ups skill is part of Review Replies for Etsy, a Claude marketplace plugin for Etsy sellers. It shows which Etsy buyers are due a message and supplies the text ready to send. The message might be a thank-you, a shipping note or a review request. The plugin's listing says to use it when a seller wants to follow up on orders or thank buyers.